**What goes in a PR description for anthropic-sdk-python?**

The repository's CLAUDE.md, the contributor guide for the Anthropic SDK for Python, asks the description to say three things:

1. What was wrong, shown with a before-and-after example.
2. What changed.
3. How you know it works.

The description also has to stay current. If later commits change the scope of the pull request, the author updates the description to match. For instance, a PR that began as a fix to one method and grew to cover several should end up with a description of the larger change, since the first version no longer says what changed.